**Limiting how many tool rounds one query can take**

One query to Claude can lead to a series of tool requests, so the TypeScript MCP (Model Context Protocol) tutorial client, docs version 2026-07-28, caps the number of rounds. Below the cap, each request for tools is carried out and the loop continues with the results. At the cap, the loop ends and a notice giving the number of tool-use turns joins the output:

```typescript
finalText.push(`[Stopped after ${MAX_TOOL_TURNS} tool-use turns]`);
```

The signal that starts each round is a Messages API `stop_reason` of `tool_use`, and the cap is the constant `MAX_TOOL_TURNS`.